When an AI collaboration produces a bad result, the cause usually lies at an earlier point than the moment the problem shows up. In most cases it is a prior lapse in description, discernment or diligence, three competencies that sit with Delegation in the 4D Framework. This account of AI failure comes from "AI Fluency for builders", Claude Academy's course for product people, designers and makers.